On a freshly created cluster, a startup's only DevOps hire, Aisha, is listing what to do before the first sandbox install. She assumes the chart brings along whatever makes Kubernetes understand kinds like SandboxTemplate and SandboxWarmPool.

It does not. The cma-sandboxes Helm chart, from the Kubernetes recipe in the anthropics/anthropic-cli repository, creates a SandboxTemplate and a SandboxWarmPool named `cma-sandbox`, but it installs neither the Agent Sandbox controller nor the resource types that come with it. The operator provides them first.

Aisha has two ways to do that. One is the GKE add-on. The other is the upstream controller, which has to be installed together with its extensions. The install guide for the Kubernetes recipe explains how to set this up. Once the controller and its resource types are on the cluster, and the other prerequisites are met, she can run `helm install`.